**The quicker responses paused after a busy spell**

Hiro built a pair-programming panel whose sessions run in fast mode. After a burst of heavy use, the panel's speed badge had nothing sensible to show: fast mode was no longer active, yet no explanation came back. He nearly added code to switch it on again.

The TypeScript Agent SDK reports this through `fast_mode_state` on `SDKResultMessage`, the final result message. The value is `"on"`, `"off"` or `"cooldown"`. After a fast mode rate limit, Claude Code reports `fast_mode_state: "cooldown"` and supplies no reason code in `fast_mode_disabled_reason`. Claude Code re-enables fast mode when the cooldown expires, so Hiro needs no recovery code.

```typescript
// inside the loop over query() messages
if (message.type === "result" && message.fast_mode_state === "cooldown") {
  console.log("Fast mode is cooling down and will return when the cooldown ends");
}
```

His badge needs three states, with the cooldown detected from the state field alone.